**Changing the ranges on an organization's IP allowlist**

To change which IP ranges an organization's allowlist holds, a caller of the Claude API sends a complete new list, which takes the place of the old one in a single atomic write. Omitting a range from that request deletes it from the allowlist. Whether the list is enforced stays as it was, because this request switches enforcement neither on nor off. The beta operation that does this is Replace IP Allowlist:

```
POST /v1/organizations/ip_allowlist
```